The `sonnet · medium · cached` configuration, meaning Sonnet at medium effort with auto caching on, was the cheapest entry in the model and effort sweep to pass 10/10 claims in the saved run of the Claude Cookbook guide "Cost Optimization on the Claude API" (August 9, 2026). It cost about $0.05 per task, or $494 to $500 per 10,000 tasks, compared with $2,906 for the uncached Opus baseline. Agent loops are nondeterministic, so a different run may produce different results.